# Decision guide: which call changes this organization setting?

In the Claude API's beta Organization reference, several resources use one path for more than one operation, and the HTTP method chooses between them.

**You want a whole plugin marketplace to follow one installation default.**

```
POST /v1/organizations/plugin_marketplaces/{marketplace_id}
```

This works on the organization's own marketplaces. An installation setting says which members a Plugin is for, and the default becomes the organization-wide setting of every Plugin in the marketplace that has none of its own. Consider future additions before setting it, because Plugins added later get it too. To retrieve the marketplace by ID, send `GET` to that path.

**You want members to stop asking for a directory connector.**

```
POST /v1/organizations/connector_request_blocks/{directory_connector_id}
```

The connector is blocked for the organization even if no member ever requested it. If you change your mind, `DELETE` on the same path removes the Connector Request Block, and members can ask again.

**You want to inspect, adjust or remove a telemetry destination**, meaning an OpenTelemetry destination registered for the organization. The path is:

```
/v1/organizations/telemetry_destinations/{destination_id}
```

- Choose `GET` to read the configuration, the state and the most recent delivery results.
- Choose `POST` to change the settings, the state or the workspaces the destination covers.
- Choose `DELETE` to remove the destination. Its workspace list is deleted with it.

To change only which workspaces a destination covers, the `POST` is enough, and the destination stays registered.